**What `betas` value do I pass for Agent Skills? I assumed anything involving skills goes through `client.beta.messages`.**

None is needed. On the Claude Messages API, Agent Skills (bundles of instructions and files that Claude loads when relevant, such as Anthropic's `docx` skill) work through the ordinary `client.messages.create(...)` method with no beta header. The listing endpoint behaves the same way: `GET /v1/skills` returns the available skills without any beta header. What each request does need is the `container` parameter naming the skills and the code execution tool. In Python:

```python
client.messages.create(
    model="claude-opus-5-6", max_tokens=16000,
    container={"skills": [{"type": "anthropic", "skill_id": "docx", "version": "latest"}]},
    tools=[{"type": "code_execution_20260521", "name": "code_execution"}],
    messages=[{"role": "user", "content": "Draft a one-page project brief as a Word file"}],
)
```